**Turning a URL or pattern into an accepted domain entry**

Values copied from a browser or a pattern list need trimming before they work as web tool domains in Claude Managed Agents, which uses the `managed-agents-2026-04-01` beta header. Strip the scheme from `https://example.com`, the port from `example.com:443`, and the wildcard from `*.example.com`. For `web_fetch`, also drop any path, as in `example.com/*`. All four reduce to `example.com`, which already covers subdomains. That plain hostname is what belongs in `allowed_domains` or `blocked_domains` on the `web_search` or `web_fetch` toolset entry.